Captions for a QuickDesign video are meant to be added as a separate step after generation: `quickdesign video subtitle`, whose dedicated endpoint runs real ASR (automatic speech recognition). The generation prompt itself should always carry `No subtitles or on-screen text.` The reason, given by the QuickDesign skill in the anthropics/claude-plugins-community repository, is that quoted speech triggers burned-in captions with cut-off sentences, paraphrased wording and bad timing in Seedance 2.0 Reference-to-Video.